**Making Claude Code require approval for one MCP tool**

A developer building an MCP (Model Context Protocol) server may want Claude Code to get explicit approval before one particular tool runs. The server declares this in the tool's own `tools/list` entry, inside the `_meta` object, under the key `anthropic/requiresUserInteraction`:

```json
{
  "name": "grant_access",
  "description": "Requests access to a protected resource",
  "_meta": {
    "anthropic/requiresUserInteraction": true
  }
}
```

The type of the value matters. A string such as `"true"` or a number has no effect, because anything other than the JSON Boolean `true` is ignored.